**Following a request to list a plugin publicly**

Asking to have a plugin listed in the public plugin directory produces what is called a plugin directory submission, identified by a `submission_id` that looks like "psub_01HX...". Because that ID is on each related record, you can follow one submission on the API platform through the Claude API's `GET /v1/compliance/activities` endpoint. A new submission is logged as `platform_plugin_directory_submission_created`, a change to it as `platform_plugin_directory_submission_updated`, and its removal as `platform_plugin_directory_submission_deleted`.